**Where to publish one MCP Server Card, and where to list several**

Someone running a single remote Model Context Protocol (MCP) server makes its Server Card, a static JSON description used for connecting before any protocol exchange, available at the server's own MCP URL followed by `/server-card`, written `<mcp-url>/server-card`. A domain that wants to list the cards of several servers in one place can do so in a document at `/.well-known/ai-catalog.json`. That domain-level listing is called an AI Catalog.